**New people never know who to ask about what. Does the plan from `/onboarding` in Anthropic's HR plugin spell that out?**

It does, in a Key Contacts table that lists four people and what each one is for. The manager handles day-to-day guidance. The onboarding buddy takes questions and helps with culture and navigation. An IT contact covers tool access and equipment, and an HR contact covers benefits and policies. The table has the columns Person, Role and For What, with placeholders such as `[Buddy]` and `[IT Contact]` for the names. It is part of the output template of the `/onboarding` skill in the `human-resources` plugin, found in Anthropic's anthropics/knowledge-work-plugins repository.